When a server needs Zoom events with less delay than webhooks give, or needs two-way communication, the partner-built Zoom plugin for Claude points to WebSockets. The same advice covers real-time dashboards, live monitoring, and security-sensitive industries, for which the plugin's guide notes that there is no exposed endpoint. Two skills are needed in order: first `zoom-rest-api`, then `zoom-websockets`. In the guide "Retrieve Meeting Details and Subscribe to Events", this approach is Pattern 2, titled REST API + WebSockets (Server-Side Low-Latency Events).